**Q: Sign-in to our managed MCP server fails in Claude Desktop, and `main.log` mentions a rejected referrer host. What do I do with that?**

This happens when the identity provider completes sign-in from a host other than the one in its authorization URL. Take the hostname that `main.log` names and enter it in the server's **Additional redirect referrer hosts** field. If several hosts are involved, list them all and separate them with spaces. The field is one of the OAuth fields that the Enterprise Admin Console shows when the managed MCP server's **OAuth** menu is set to **Bring your own client**.